**Q: Is there something in the Claude marketplace for editing video or podcasts?**

Yes, Descript is listed as a plugin in the Claude marketplace, at claude.com/marketplace/plugins/descript-descriptinc. The listing describes it as "a video and podcast editor you direct from Claude." The arrangement is that you say in Claude what you want done to a recording, such as cleaning up a podcast episode or turning a webinar into short social clips, and Descript carries out the editing. The listing page has an "Add to Claude" link and names what the plugin includes, among them create-clips, edit-podcast-recording and edit-talking-head-video.